The system card for Claude Sonnet 5.6 is the Anthropic document that records the safety evaluations and deployment decisions for the model. It is hosted on anthropic.com at https://www.anthropic.com/document/claude-opus-5-6-sonnet-5-6-system-card. The system card is a separate resource from the announcement, which is the launch post for Claude Sonnet 5.6 (`claude-sonnet-5-6`), released December 21, 2026.